A site reliability engineer's job refreshes the on-call runbook in the wiki, and its save attempt comes back with a `409`. The job had sent the same version number that it had just read.

That is the cause. Confluence Cloud updates a page with `PUT /api/v2/pages/{id}`, and `version.number` in the body must be the version that was read plus 1. The confluence-api skill's endpoint reference in Anthropic's claude-tag-plugins repository warns that a request which doesn't increment the version gets a `409`. If the engineer read version 7, the update carries 8:

```json
{
  "id": "12345",
  "status": "current",
  "title": "On-call runbook",
  "spaceId": "98765",
  "parentId": "11111",
  "body": {"representation": "storage", "value": "<p>Updated steps</p>"},
  "version": {"number": 8, "message": "Refresh steps"}
}
```

The `version` object also holds a `message` field alongside the number.